# MCP Registry working group

Registry is the Model Context Protocol (MCP) working group that builds and maintains the official MCP Registry together with its server metadata ecosystem. Radoslav Dimitrov (GitHub `rdimitrov`) is the group's lead. Its Discord channel is `#registry-dev`, a name that ends in `-dev` rather than the `-wg` suffix that most working group channels carry.